**How long do pauses have to get on the Fable models before paying for the 1-hour cache makes sense?**

Close to an hour. Claude Fable 5.1 and Claude Fable 5.2 read the prompt cache at 0.025x the input price, so for pauses of some minutes, keep the 5-minute cache warm with keep-alive (refresh) requests. Choose the 1-hour duration when pauses run toward an hour and few go past it.

On Fable 5.2, Anthropic found keep-alive about 4.5% to 19% cheaper than the 1-hour cache, both with 10% of turns paused and with a 6-minute pause before every turn. The 1-hour cache came out ahead only with a 45-minute pause before every turn, by about $0.12 USD on a session of 5 bug reports.